`tools=[browser]` in Python and `tools: [browser]` in TypeScript attach a driver to the tool runner for Anthropic's beta SDK browser toolset. The entry is the driver instance itself, the object that operates the browser. Cleanup stays with the developer, since the runner never closes the toolset. In this TypeScript fragment, `client` is an `Anthropic` client and `browser` is the driver instance:

```typescript
try {
  const runner = client.beta.messages.toolRunner({
    model: "claude-opus-5-6",
    max_tokens: 1024,
    tools: [browser],
    messages: [{ role: "user", content: "Open example.com and tell me its heading." }]
  });
  for await (const message of runner) {
    console.log(message);
  }
} finally {
  await browser.close();
}
```